A marketing operations lead tidied up Slack by deleting a channel and recreating it under the same name. The next morning, Claude's requests from that channel no longer matched the company's AWS trust policy condition.

With Claude Tag's federated agent access, a token's full subject ends in `/agent/cagt_...`, the channel's agent ID, and that ID can change. Deleting and recreating a Slack channel creates a new agent. The ID can also change when a channel is shared with another workspace in the Enterprise Grid or stops being shared.

Any rule pinned to a full subject can then stop matching: a gateway mapping, an AWS trust policy condition, a Google Cloud IAM binding, or a VPC Service Controls rule. The cloud administrator must update such a rule whenever a channel's agent ID changes.